**Code review: a Python error handler for Compliance API calls**

The client under review serves a linked Claude Console organization with Enterprise Frontier Safeguards (EFS), under a Claude Enterprise parent whose Compliance API is off.

```python
def explain(status, body):
    if status == 403:
        return "Add the missing scope to this key"
    return "Unexpected error"
```

*Comment 1: log the message.* A call beyond the key's scopes returns a 403 of type `permission_error`, and the message lists what the key carries:

```json
{
  "error": {
    "type": "permission_error",
    "message": "Missing required scopes. Got: ['read:compliance_activities'] Needed one of: ['read:compliance_user_data', 'read:org_audit']"
  }
}
```

Return `body["error"]["message"]`. If you parse it, handle both labels: delete endpoints say `Needed: [...]`, and the others say `Needed one of: [...]`.

*Comment 2: the advice is wrong for our key.* Our key begins with `sk-ant-admin01-`, which marks a Console Admin API key. Its Compliance API scopes depend on when it was created. Scopes are selected at creation only for `sk-ant-api01-` keys, which are Enterprise Admin API keys, also called Compliance Access Keys when they hold Compliance API scopes alone. A Console Admin API key can't carry the scopes for endpoints such as users, groups, roles, chats, files and projects, so a 403 there is expected.

*Comment 3: a 400 is not unexpected.* While the parent's Compliance API is off, a key that has the right scopes for those endpoints gets the 400 error "Compliance API not enabled". Give that case its own branch.

*Comment 4: cover stale keys.* A key created before the organization accepted the EFS and Enterprise Data Controls terms can fail with "Insufficient scope: Activity Feed" or "Key not restricted to the organization". The remedy is a new Console Admin API key, which is restricted to this organization and can't read others under the parent.